The CarGurus plugin for Claude searches vehicle listings in two ways. It accepts specific criteria, such as price, make, model or mileage. It also accepts broader needs that name no particular vehicle, and its Claude marketplace listing gives three examples of these: "cars that are safe in the snow," "great family cars," and "reliable commuter vehicles."